**I'm porting my Messages API agent to Claude Managed Agents and can't find where to pass my `messages` list each turn. What am I missing?**

There is no list to pass back. With a Messages API loop, the conversation history array is yours to maintain, and it goes along with every turn's request. Claude Managed Agents (beta) moves that job to the session, which keeps the history server-side. Your client sends events and receives events. In the Python SDK, a new user turn is one event for an existing session:

```python
client.beta.sessions.events.send(
    session.id,
    events=[{"type": "user.message", "content": [{"type": "text", "text": task}]}],
)
```

Here `task` is the text of the new message. Earlier turns are not included, so the code that appended to your history array can be removed.